A per-message effort change is the Claude API alternative to editing top-level `effort`, which should be treated as restarting the prompt cache. It keeps the cache under two conditions that must hold together: the model accepts it, and the `thinking` setting sent in the request accepts it. In any other combination the API returns a 400 error. Confirm support for the exact model and `thinking` setting that the code sends before relying on it.